An RBAC Group's Claude Code managed settings can show a creation time that predates the day the group got them. This happens because the timestamp tracks the first storage of the settings document itself, and giving the group a different document changes the value. In the beta Claude Code Managed Settings API, available only to Claude Enterprise organizations, this RFC 3339 timestamp is the `created_at` field of the `BetaClaudeCodeRBACGroupManagedSettings` object that Get RBAC Group Claude Code Managed Settings returns.